A ticket at a laundry-service chatbot vendor estimates three days for "a separate Google Cloud registration path." The existing code registers clients' S3 buckets, and a new hospitality client uses Google Cloud Storage.

The estimate is too high for the registration request. For Enterprise Frontier Safeguards (EFS) on Claude Platform, both clouds use `POST /v1/organizations/external_storage`, and only `provider_config` changes. The Amazon S3 value looks like this in Python:

```python
provider_config={
    "type": "aws",
    "account_id": "444455556666",
    "bucket_name": "exampleco-claude-retention",
    "region": "us-east-1",
}
```

For Google Cloud Storage, the developer replaces it with the `gcp` configuration from the "Register your bucket" step. `display_name` and `user_profile_id` stay in the request, and the profile still can't be added later. The field is spelled `providerConfig` in Java and PHP and `ProviderConfig` in C# and Go.